**Ending the copy-and-paste lookup routine**

Security analyst Jamal receives a suspicious indicator, pastes it into several lookup sites, compares the answers in a notepad, and retypes a summary for his team's tooling. The queue grows faster than he can clear it.

The Claude Cookbook recipe "Threat intelligence enrichment agent" (April 2026) builds an agent for this routine. It autonomously investigates IOCs (indicators of compromise) by querying multiple threat intel sources and cross-referencing the findings. It maps them to MITRE ATT&CK, the catalog of attacker tactics and techniques, and produces structured reports for integration with SIEM (security information and event management) and SOAR (security orchestration, automation and response) systems. By following the recipe, Jamal can hand the lookups, comparison and mapping to an agent and feed its structured report into his SIEM or SOAR tools.